**503 when submitting my tool's output. Is the call dead now?**

No, the call keeps waiting until it has a result. In a Claude Managed Agents (beta) session with async tools, which lets the agent work while its tool calls run, the fix is to send the same `user.custom_tool_result` again.

Resend whenever the request fails with a network error, a 429 or any 5xx status. If the first attempt did get through, the second result has no effect on the call, so a duplicate is harmless. Giving up is the real hazard, because the call then goes on waiting. Recording the result in storage that outlives your client before you send it means you still have it to resend after a restart.